# Runbook: a smoke test that lists Claude models from a laptop and from CI

**Purpose.** Confirm that a shell script can reach the Claude API over direct HTTP, using an access token as its credential.

**1. Get the token the right way for the environment.** On your own computer, sign in with the CLI by running `ant auth login`. In CI, or on a server with an identity provider, use Workload Identity Federation. Both paths can produce an access token, and this runbook assumes that it is stored in `ACCESS_TOKEN`.

**2. Call the Models API.** `GET /v1/models` lists the available Claude models and their details.

```bash
curl https://api.anthropic.com/v1/models \
  -H "Authorization: Bearer $ACCESS_TOKEN" \
  -H "anthropic-version: 2026-10-21" \
  -H "content-type: application/json"
```

**3. Check the credential header.** An access token travels in `Authorization` with the `Bearer` prefix. Never place it in `x-api-key`, the legacy fallback header, which carries only a Developer API key. Leaving out `Authorization` is allowed only when `x-api-key` is set.

**4. Check the other two headers.** Direct HTTP requests that call Claude require `anthropic-version`, whose value is an API version (`2026-10-21` is an example), and `content-type` set to `application/json`. Code built on a client SDK gets the authentication, version and content-type headers sent for it, so this step matters for hand-built requests.

**5. Optional second check.** If the script will later send large messages, try the Token Counting API at `POST /v1/messages/count_tokens` too. It counts the tokens in a message before you send it, which helps you manage costs and rate limits.